Getting a marketing document reviewed by legal at Anthropic starts with posting its link in a dedicated Slack channel. A lawyer with no engineering background configured that channel, writing the specific rules and instructions that Claude follows there through Claude Tag, Anthropic's product for using Claude inside chat tools. Anthropic's post of August 28, 2026 identifies her as product counsel Molly Villagra.